To earn a completion badge for studying AI fluency in a creative setting, a learner finishes the single quiz at the end of the relevant Claude Academy course. That course runs 5 hours in total, spread over 8 lessons, and goes by the name "AI Fluency for creative work".